**Who makes the API Connections plugin for Claude? I heard Anthropic builds it because it has a Verified badge.**

Anthropic does not make it. The Claude marketplace lists the plugin under the full name API Connections - Automations.app, and its maker is Automations.app. The badge you saw is the plugin's developer tier, which is Verified. That tier means Anthropic has verified the identity of the developer behind the plugin. For browsing purposes, the plugin appears in two marketplace categories, Data and APIs.